The hint in Claude Code's `Could not find merge-base` error changes with what Claude Code observed. When the base branch you passed to `/code-review ultra` was already in your clone, and `git merge-base` still found no commit shared with your branch, the refusal of the ultrareview tells you to check that the branch exists locally or on origin and to try fetching it:

```text
Make sure <branch> exists locally or on origin (try `git fetch origin <branch>`)
```